# Decision guide: does Claude Desktop v2.37337.1 require action on a standard deployment?

Many changes in Claude Desktop v2.37337.1 (2026-10-13) targeted third-party deployments, but the ones below reached standard deployments as well.

**Does any policy hold only the former extension keys?** Those keys are `isDxtEnabled`, `isDxtSignatureRequired`, and `isDxtDirectoryEnabled`, which the release removed. The outcome depends on where the policy lives:

| Policy holding only former names | Outcome from v2.37337.1 |
|---|---|
| macOS profile | Not read as managed configuration; device unmanaged |
| Windows user policy | Not read as managed configuration; device unmanaged |
| Windows machine policy | Configuration error; local settings stay disabled |
| Linux managed settings file | Configuration error; local settings stay disabled |

In each case, set `isDesktopExtensionEnabled`, `isDesktopExtensionSignatureRequired`, and `isDesktopExtensionDirectoryEnabled` to the same values.

**How do your Windows rules allow Claude?** The release moved the app and installer to a renewed signing certificate from the same publisher. If a rule allows Claude by publisher, no change is needed. If it pins the certificate, add the new one and keep the old one beside it.

**Should users be able to install extensions from a folder?** If not, use `developerModeEnabled`, added in this release. It lets admins turn off Developer Mode and block folder installs, and it applies on standard and third-party deployments alike.

**Is anything worth telling users?** Two features arrived. "Open in new window" keeps a chat beside the main window in a window of its own. Auto save came to the Files pane editor in Code, and the pane menu has an option to switch it off.